The observation template in Anthropic's `k12-lesson-plan-creation` skill is something the teacher writes on during class. For that reason the skill's file `rendering/claude-artifact.md` (GitHub repository anthropics/k12-teacher-skills) tells Claude to make it Design pages, the US-Letter pages held on a Design canvas, and not a Claude Doc. The same file sets two fallback rules. Without Claude Docs functionality, every document becomes Design pages. When Claude is uncertain which format a document needs, it should go with Design pages.